**Q: My connector serves skills over MCP and they load fine for me in Claude, but one tester on a paid plan never gets them in chat. What should I have her check?**

Several kinds of Claude chats don't load skills from MCP servers, so go through them in turn:

- **Message box:** if it offers a choice of **Chat** or **Cowork**, the account doesn't have the unified Claude experience, which combines chat and Cowork. Chats outside that experience don't load skills.
- **Model picker:** chats without a supported model don't load skills, and neither do most chats with **Auto** selected.
- **Organization:** chats in an organization with a compliance setting such as HIPAA don't load them.

If she signs in on a Team or Enterprise plan, her organization must also turn skills on.